Nobody at the newsroom remembers who wrote half the instructions that its fact-checking agent loads. The team has pointed the agent at Claude Fable 5.2 and set `effort`, the level that controls how much the model thinks, and is tempted to leave the old text alone.

The next migration step is to read all of it: system prompts, skills, agent files, memory files, notes and harness text. Remove or test whatever was designed for earlier models, because in Anthropic's testing some of it raised cost, caused side effects, or no longer had an effect. Candidates include standing orders to delegate, hard style limits that can make Claude Fable 5.2's prose choppy, stale cautions, and lines like "answer directly without deliberating," which don't stop its thinking at `medium` and above.

Apply the edits to new conversations only. Resuming a stored conversation after changing `system` can return a 400 error.